**Q: I use `/code-review` in Claude Code on my own branches. A coworker says we should "turn on Code Review" for the org. Isn't that the same thing?**

The names are close, but they're two different things. `/code-review` is a command you type at the Claude Code prompt. It runs in your session, works on any plan, and reports its findings in your conversation.

Code Review is a managed service that reviews every pull request on GitHub for your organization. Those reviews happen automatically, without a developer typing a command. An Owner or a Claude Ship admin is the one who turns it on.

Use the command to check your changes while you work. Your coworker's suggestion fits when the goal is automatic review of each pull request in a repository.